**Conventional Commits in anthropic-sdk-python**

Conventional Commits with a scope drive release-please in the anthropic-sdk-python repository, according to its CLAUDE.md. Each subject opens with a type and a scope in parentheses, as in the guide's three examples:

```text
feat(tools):
fix(client):
chore(internal):
```

Release-please is the tool that writes `src/anthropic/_version.py`, `.release-please-manifest.json` and `CHANGELOG.md` for the Anthropic SDK for Python. The guide warns that the changelog sections drop untyped subjects, so a commit subject with no type is left out of them.